Moving an application between platforms can change which Claude models are able to summarize old turns and keep new ones intact. Claude Opus 5.6, for example, is supported on Claude Platform on AWS but is not listed for Microsoft Foundry hosted on Azure. The feature in question, keep-tail compaction, has beta status on Microsoft Foundry (hosted on Azure or on Anthropic), Claude Models on Google Cloud (Google managed), Claude Platform on AWS, Amazon Bedrock (bedrock-runtime), Amazon Bedrock and the Claude API, with model support varying by platform.